**Exercise: write a Python check for the Claude API's bad-beta response**

*Task.* A small Python client calls the Claude API over raw HTTP and sets `anthropic-beta`, the header that enables beta features, by hand. Write a function that recognizes a rejected beta value from the status code and the parsed JSON body.

*What the function must match.* The Claude API answers with HTTP `400` when a request names a nonexistent beta or one that the organization cannot access. This body serves as the test fixture:

```json
{
  "type": "error",
  "error": {
    "type": "invalid_request_error",
    "message": "Unexpected value(s) `invalid-beta-name` for the `anthropic-beta` header. Please consult our documentation at platform.claude.com/docs or try again without the header."
  },
  "request_id": "req_011CcnGfC9fELffo2EALu4Wd"
}
```

*Solution.*

```python
def describe_beta_rejection(status, body):
    if status != 400 or body["type"] != "error":
        return None
    error = body["error"]
    if error["type"] != "invalid_request_error":
        return None
    if "`anthropic-beta`" not in error["message"]:
        return None
    return f'{body["request_id"]}: {error["message"]}'
```

*Discussion.* Nesting is the easy thing to get wrong. `invalid_request_error` and `message` sit inside the `error` object, whereas `request_id` sits at the top level beside `"type": "error"`. The function returns the message whole because the offending name is quoted in it between backticks, here `invalid-beta-name`, and that tells a reader which value was refused.

Manual parsing like this suits a raw HTTP client, which works directly with the status codes, error shape and request IDs that the Claude API returns. A program built on the Python SDK can handle errors with the SDK's typed exceptions instead.